# How to run a Claude Code scheduled task on GitHub events

A GitHub trigger makes a Claude Code cloud scheduled task (formerly a routine, and currently in research preview) start a new session automatically when a matching event occurs on a connected repository. Sessions are never reused across events: updating a pull request twice yields two independent sessions.

## Before you start

The Claude GitHub App must be installed on the repository that you want to subscribe to. This holds whether you configure the trigger on the web or in the CLI. Having run `/web-setup` in the CLI is not enough, because that command grants repository access for cloning but neither installs the app nor enables webhook delivery.

## On the web

1. Go to claude.ai/code/routines and click the task.
2. Open the menu next to its name and select **Edit** to bring up the **Edit scheduled task** dialog.
3. In the **Trigger** row, click **+** and choose **GitHub event**.
4. Change the repository if needed, choose an event, and add filters if you want them.
5. Click **Save changes** at the bottom of the dialog, which applies the trigger.

The web UI prompts you to install the Claude GitHub App if it is missing.

## From the CLI

This path requires Claude Code v2.1.225 or later.

1. Install the app from https://github.com/apps/claude first.
2. Ask Claude to attach the trigger to a scheduled task that already exists:

```text
/schedule add a GitHub trigger to my nightly review for pull requests opened in acme/webapp
```

After adding the trigger, Claude replies with a link to the task that the trigger fires.